**How to set up Claude for Small Business and get a Monday brief**

Claude for Small Business is a plugin from Anthropic that runs in Claude Cowork, the desktop app where Claude works directly with your files and connected tools. These steps take you from installation to a recurring weekly report.

1. Install the plugin.
2. Start onboarding. Either ask Claude to "help me get set up" or run the command:

```
/smb-onboard
```

3. Connect the tools your business already uses.
4. Pick a task. For the weekly brief, ask "give me my Monday brief" or run:

```
/monday-brief
```

5. Decide on timing. The plugin can set each workflow to run on a schedule you choose. If you set the brief to "weekly" during setup, it runs at the same time every Monday.
6. Choose whether to push the brief to a standing dashboard, which is an option delivered via an artifact or website.

**What the brief contains**

The result fits on one page and covers five things:

- your cash position
- last week's sales against the week before
- what moved in the pipeline
- which invoices are overdue
- the three things that need you this week

**Working from a spreadsheet**

You can also upload a spreadsheet. Claude builds the brief and your reports from whatever you share.